**Turning a weekly chore into an automated check**

The manual follow-up repeated most often this week is the starting point. See whether Claude Code's built-in /verify skill helps, then describe the procedure in plain English as if briefing a teammate on their first day. Give that text to the skill-creator plugin or place the markdown file in `.claude/skills/` by hand. Run it on a new task to confirm that the check fires, iterating as needed, and finally try chaining skills into an end-to-end flow. These are the six steps of Delba de Oliveira's verification loop creation process, published July 22, 2026.